# Building `agentctl`, a small admin command in Go

An operations team wants one binary with four subcommands for Claude Managed Agents (beta): `attach`, `files`, `freeze` and `rm-session`. Each maps onto one call in the Anthropic Go SDK. The variables `sessionID`, `fileID` and `envID` are strings taken from the command line.

```go
switch cmd {
case "attach":
    resource, err := client.Beta.Sessions.Resources.Add(ctx, sessionID, anthropic.BetaSessionResourceAddParams{
        BetaManagedAgentsFileResourceParams: anthropic.BetaManagedAgentsFileResourceParams{FileID: fileID},
    })
    if err != nil {
        panic(err)
    }
    fmt.Println(resource.ID)
case "files":
    files := client.Beta.Files.ListAutoPaging(ctx, anthropic.BetaFileListParams{
        ScopeID: anthropic.String(sessionID),
        Betas:   []anthropic.AnthropicBeta{anthropic.AnthropicBetaManagedAgents2026_04_01},
    })
    for files.Next() {
        f := files.Current()
        fmt.Printf("%s %q\n", f.ID, f.Filename)
    }
    if err := files.Err(); err != nil {
        panic(err)
    }
case "freeze":
    if _, err := client.Beta.Environments.Archive(ctx, envID, anthropic.BetaEnvironmentArchiveParams{}); err != nil {
        panic(err)
    }
case "rm-session":
    if _, err := client.Beta.Sessions.Delete(ctx, sessionID, anthropic.BetaSessionDeleteParams{}); err != nil {
        panic(err)
    }
}
```

`attach` hands an already uploaded file to a session that is open, and prints the ID of the resource that the call returns.

`files` shows one session's files because the session ID sits in `ScopeID` and the managed-agents beta constant sits in `Betas`. The command contains no paging logic, since the iterator fetches pages itself. It advances with `Next()`, reads with `Current()` and consults `Err()` at the end. The help text should tell operators that outputs may take a few seconds to be listed after a session goes idle, and that they should rerun the command if a file is missing.

`freeze` archives an environment, which makes it read-only while existing sessions continue.

`rm-session` deletes a session. Removing an environment would need a separate subcommand built on `client.Beta.Environments.Delete`, which works only if no sessions reference that environment.